Prompts and responses that Anthropic doesn't retain, with an encrypted safety record (Sealed Safety Data) written to your own storage: that combination exists for eligible organizations on Claude's most capable models, a group that includes Claude Fable 5.2. It is Zero Data Retention, offered in beta under the name Enterprise Frontier Safeguards (EFS). You use it under your agreement with Anthropic, which can mean documents like the Commercial Terms of Service, the Service Specific Terms, and the Internal use only terms.